**Signeasy plugin: the tool set**

Signeasy's plugin for Claude lists 24 tools on its Claude marketplace page. Every tool name begins with the prefix `signeasy_`. The names cover six areas: signature requests (for example `signeasy_create_signature_request`), contracts (`signeasy_query_contracts`), documents (`signeasy_list_documents`), templates (`signeasy_list_templates`), workspaces (`signeasy_list_workspaces`) and account information (`signeasy_get_account_info`). The page presents them as a single list under the heading "Tools".